**Asking Claude Code about a codebase**

Claude Code, Anthropic's coding tool that runs in the terminal through the `claude` command, answers questions about a project written in everyday language. Asked what a project does, it analyzes the files and returns a summary. More specific questions work as well:

```text
what does this project do?
what technologies does this project use?
where is the main entry point?
explain the folder structure
```

Each line is a separate prompt. Claude Code opens project files as it needs them, so adding context by hand is unnecessary.